A language-school scheduling tool is getting a Claude Fable 5.1 agent written in typed Python. The developer wants reminders that expire after one turn, and needs to know which SDK call to use and how to annotate the lists.

Those reminders are turn-scoped system messages (`clear_at: "next_user_message"`), a Claude API beta. The Anthropic Python SDK sends them through `client.beta.messages.create`, with the header named in `betas`. The type hints come from `anthropic.types.beta`.

```python
import anthropic
from anthropic.types.beta import (
    BetaMessageParam,
    BetaToolParam,
    BetaToolResultBlockParam,
)

client = anthropic.Anthropic()

response = client.beta.messages.create(
    model="claude-fable-5-1",
    max_tokens=16000,
    betas=["mid-conversation-system-clear-at-2026-08-21"],
    tools=tools,
    messages=messages,
)
```

Here `messages` is annotated as `list[BetaMessageParam]` and `tools` as `list[BetaToolParam]`. The results collected for each turn are a `list[BetaToolResultBlockParam]`.